**Cutting off access for a departing client**

When a client leaves a social-media scheduling agency, the developer wants agents to stop using that client's saved logins. His first idea is to retire the API key that originally stored them.

That isn't the way to revoke access in Claude Managed Agents (beta, header `managed-agents-2026-04-01`). Vaults, which collect one end user's third-party credentials, are scoped to the workspace, and so are the credentials inside them. Any API key with access to that workspace can reference them when it creates a session, whichever key registered them. The agency's other keys in the workspace could therefore still start sessions with the client's logins.

Revocation is done by deletion. Deleting the vault or the credential removes access: the vault when the client leaves altogether, or a single credential when only one service should be disconnected.